A release engineer named Tomasz is about to ship an update of his company's Electron app, which hosts Zoom meetings inside its own window. Some method and event names in the code were copied from older notes, and he wonders whether they are still right.

The Meeting SDK Electron preflight runbook in the Zoom plugin (part of Anthropic's knowledge-work-plugins repository) warns that SDK and API names can drift by version. It says to validate current names against the docs or raw-docs before release.

Tomasz has three places to look, all listed in the runbook. The official documentation is at https://developers.zoom.us/docs/meeting-sdk/electron/. The raw docs in the repository are under:

```
raw-docs/developers.zoom.us/docs/meeting-sdk/electron/
raw-docs/marketplacefront.zoom.us/sdk/meeting-sdk/electron/
```

He compares each name his app uses with those pages before cutting the build.